The daily-production-report skill in Anthropic's Claude for Manufacturing plugin has a defined behavior for when neither the schedule export nor routing or changeover data is available. It reports the exception with its impact on commitments and offers no proposed move. It also says that the move was not proposed because the schedule data was not available. Following the plugin's shared file `absent-is-not-zero.md`, it does not silently omit the proposal, because that would read as "nothing needed to move."